An engineer weighing a job in digital health likes companies that state a measurable ambition, and he asks what target Juno has set for itself. Juno makes an AI health assistant for people with chronic illness, with voice and text agents running on Claude. Co-founder and CEO Marshall Gould stated the aim in Anthropic's case study of the company: "We want to take the average time to diagnosis from 7.6 years down to just a couple of months, if not days." The 7.6 years is the average that studies have found for reaching a correct diagnosis of a rare condition in the U.S. Gould's statement is a goal, not a reported result. Juno's intended route is to structure medical history, lab results and daily conversation into a page a doctor can read.